On the dashboard of a fleet-maintenance app, every approval request from helper agents showed up as expected. Yet one helper's report mentioned a blocked attempt to reorder brake parts that the dashboard had never displayed.

The app used a Claude Managed Agents (beta) multiagent session and watched only the primary thread. Subagent calls that need your client, such as an `always_ask` call or an `auto` call with no determination, are cross-posted there with a `session_thread_id` naming the originating thread. A call that the server denies under the `auto` permission is handled differently: it is not cross-posted. The tool-use event and its error tool result appear only on that subagent's own thread stream, and the subagent carries on working.

To show these denials, the dashboard has to read the subagent's thread stream as well as the primary one.